Suppose a plant's scheduled export quit running three weeks ago, leaving its data out of date. The warning about that stale export belongs at the very top of what the user receives, and a footnote is not where it goes. That placement is a stated safety principle of the Claude for Manufacturing plugin from Anthropic, whose README sums it up in the phrase "Freshness is a headline."